**What should the `content` array look like for a before/after pair in the Python SDK?**

Alternate text and image blocks inside one `user` message: a short label, the image that it names, the next label, the next image, and finally the question. Labels such as `Image 1:` and `Image 2:` give each picture a name that you can use in the prompt and in follow-up turns. In this Claude API call, `image1_data` and `image2_data` hold base64-encoded PNG data:

```python
import anthropic

client = anthropic.Anthropic()
message = client.messages.create(
    model="claude-opus-5-6",
    max_tokens=1024,
    messages=[
        {
            "role": "user",
            "content": [
                {"type": "text", "text": "Image 1:"},
                {
                    "type": "image",
                    "source": {
                        "type": "base64",
                        "media_type": "image/png",
                        "data": image1_data,
                    },
                },
                {"type": "text", "text": "Image 2:"},
                {
                    "type": "image",
                    "source": {
                        "type": "base64",
                        "media_type": "image/png",
                        "data": image2_data,
                    },
                },
                {"type": "text", "text": "How are these images different?"},
            ],
        }
    ],
)
print(message)
```